Because the settings files of Claude Code plugins are local to each user, they are meant to stay out of version control. Two `.gitignore` lines keep them from being committed, one for the markdown files and one for the JSON files in a project's `.claude/` directory:

```gitignore
.claude/*.local.md
.claude/*.local.json
```

Adding both patterns to the project's `.gitignore` is something the plugin-dev toolkit's plugin-settings skill says to do always.